**Q: Our OpenTelemetry collector routes spans by team name and environment. How do I get the Claude for Office add-in to tag its spans that way?**

Return `otlp_resource_attributes` from your bootstrap endpoint, the admin-hosted handler that supplies per-user config to the add-in. The value is a string in `key1=value1,key2=value2` format, matching the standard `OTEL_RESOURCE_ATTRIBUTES` variable:

```json
"otlp_resource_attributes": "team.name=platform,deployment.environment=prod"
```

The add-in merges these pairs into the OpenTelemetry Resource on every span. The key is meant for your situation, in which a collector requires specific resource attributes for routing or attribution.